**I'd like to follow the effort to get MCP Tasks into the core protocol. Who's driving it, and is there a deadline I should put in my calendar?**

Luca Chang, whose GitHub handle is @LucaButBoring, champions that effort. He is listed for the work item "Tasks stabilization and core protocol promotion" in the charter of the Model Context Protocol (MCP) Tasks and Events Working Group, where the item carries the status In Progress. You have no deadline to note, because the target date for this item is blank. Chang, of Amazon Web Services, is also one of the working group's four leads.